**C#, PHP, Ruby: exact Anthropic SDK client names for Claude on Google Cloud?**

Each of those languages has two, one per offering.

For Claude Models on Google Cloud (Anthropic managed), in which Anthropic operates the Claude API, C# uses `AnthropicGoogleCloudClient`, PHP uses `Anthropic\GoogleCloud\Client`, and Ruby uses `Anthropic::GoogleCloudClient`.

For Claude Models on Google Cloud (Google managed), in which Google operates Claude models on its Agent Platform, the C# client is `AnthropicVertexClient`, the PHP client is `Anthropic\Vertex\Client`, and the Ruby client is `Anthropic::VertexClient`.

Within one language the pair differs by a single word: `GoogleCloud` marks the Anthropic managed client and `Vertex` marks the Google managed one. The PHP names are written with backslashes, and the Ruby names with `::`.